A self-publishing novelist sets her book in Crimson Pro and worries that the book itself must now carry the typeface's terms. It need not. Crimson Pro is listed in the THIRD_PARTY_NOTICES.md file of Anthropic's anthropics/skills repository under the SIL Open Font License 1.1, and condition 5 of that license draws the line. The Font Software, meaning the files released under the license, must be distributed entirely under this license and must not be distributed under any other, whether modified or unmodified, in part or in whole. The same condition adds that this requirement "does not apply to any document created using the Font Software." Her novel is such a document. If she distributed the font files themselves, even a part or an edited copy, they would have to stay under the OFL.